Binti, a technology company for child welfare agencies, is credited in Anthropic's customer case study with four overall results for the agencies it supports. It helped them reduce time spent on administrative work by 20-40%, increase the number of foster and adoptive families approved annually by about 30%, and reduce the number of days to approve those families by about 18%. It also helped them approve over 100,000 foster and adoptive families in total. The case study presents these as Binti's overall impact and says Claude now lets the company drive even greater impact.